An airline's rebooking assistant runs on Claude Platform on AWS, and its platform engineer is writing an internal admin tool. The tool must set up, inspect, check and retire the places where the organization's telemetry is exported, and she wants its role to hold only the permissions each screen uses.

Those export targets are telemetry destinations, found under `/v1/organizations/telemetry_destinations`. Each route has an IAM action with the `aws-external-anthropic` prefix:

| Request | Action |
| --- | --- |
| `POST` collection | `CreateAccountTelemetryDestination` |
| `GET` collection | `ListAccountTelemetryDestinations` |
| `GET /{id}` | `GetAccountTelemetryDestination` |
| `POST /{id}` | `UpdateAccountTelemetryDestination` |
| `DELETE /{id}` | `DeleteAccountTelemetryDestination` |
| `POST /{id}/test` | `TestAccountTelemetryDestination` |
| `GET /{id}/workspaces` | `ListAccountTelemetryDestinationWorkspaces` |

All seven are account-scoped, so her statement uses `Resource: "*"`. Because a destination can export telemetry from every workspace in every region, she gives the create and update actions only to principals trusted with all of it.